**Reference: configuration names touched by Claude Code 2.1.257**

Each entry gives a variable, setting or flag of Claude Code, Anthropic's agentic coding tool, and what version 2.1.257 did to it.

**`CLAUDE_CODE_SUBAGENT_MODEL_FORCE`** (new environment variable). It applies `CLAUDE_CODE_SUBAGENT_MODEL`, or the main model, to every subagent. Model overrides given per spawn are ignored, and so are overrides written in agent definitions.

**`CLAUDE_CODE_ENABLE_GATEWAY_MODEL_DISCOVERY=1`** (changed). This enables gateway model discovery, which supplies entries for the `/model` picker. Setting `CLAUDE_CODE_DISABLE_NONESSENTIAL_TRAFFIC` no longer stops it from running, because discovery sends queries to the user's gateway and nowhere else.

**`description`** (new, supplied by the gateway). A discovered picker entry can carry this field. When the gateway provides none, the entry keeps the label "From gateway".

**`timeFormat`** and **`timeZone`** (new settings). The first appears under the name "Time format". They apply to the turn-end clock and to timestamps in the transcript view, with a choice of 12-hour, 24-hour, 24-hour UTC or a strftime pattern.

**`--configure-git`** (improved flag of `claude self-hosted-runner`). Besides its earlier work, it now turns on git push negotiation. The effect shows on the first push of a new branch from a stale clone, which sends just the new commits instead of the entire tree.